HubSpot is the spine of the growth-pulse skill in Anthropic's Small Business plugin, which is published in the GitHub repository anthropics/knowledge-work-plugins. The skill draws its funnel views from HubSpot, such as deals by stage with their create and close dates. When HubSpot is not connected, funnel conversion is unavailable and the pulse leans on revenue trend instead. A fallback exists: a deal export from the CRM, supplied as a CSV file, gives the same funnel views.